To see which artifacts they added or asked to add to their profile or Explore, a Claude user can check their data export, which lists them. The same export holds the Claude profile itself and the hearts the person gave. Every heart comes with the time it was given, while the artifact's link appears only when that artifact remains public.